Noor runs a small language school and maintains its Claude API chatbot herself on weekends. Each student message resends a long curriculum guide and the whole chat so far. She wants to stop that repeated processing with the smallest possible code change.

Automatic caching is the simplest way to start with prompt caching, which stores content the model has already seen so later calls don't reprocess it. Noor adds a single top-level `cache_control` to her request. That places the cache breakpoint for her, the marker for how much of the prompt to cache, so she doesn't choose a position herself.

To confirm it works, she can look at a second turn, which resends the guide and the first exchange. On that response, `usage.cache_read_input_tokens` shows whether the cache was read. Explicit breakpoints, up to four, remain an option if she wants manual placement.